**Q: New here. I added only the thinking-binding beta header to a Claude Fable 5.1 request and got the entry below. Did the model see my block or not?**

```json
{"type": "thinking_mismatch_allowed", "path": "messages.7.content.0", "reason": "prefix_binding_mismatch"}
```

It did. This `input_transformations` entry means the block failed the preserved-thinking prefix check, which compares the `system` prompt, `tools` and earlier messages you sent with the conversation recorded in the block's `signature`. The request got no error, though, so the block reached the model unchanged and was billed.

That outcome is possible on Claude Fable 5.1, for example, when `thinking.block_binding.prefix_mismatch_behavior` is unset. The header `thinking-binding-controls-2026-08-01` alone records the check without turning enforcement on. Treat the entry as evidence that something earlier in the conversation was edited.